**Vaisala Xweather: an overview of the plugin**

Vaisala Xweather is a plugin in the Claude marketplace on claude.com. Its listing sums it up in one line, "Access real-time, forecast, and historical weather," and describes it as providing weather intelligence across those three time frames for analysis and planning. The listing also states a purpose: the plugin is designed to support operational decisions that rest on observed conditions and on forecast conditions.

The plugin lists 21 tools, and they follow one naming pattern. Each name opens with the prefix `xweather_get_` and continues with words for the kind of weather data concerned.

Four of the 21 form a group for conditions and summaries. They fall into two pairs, and each pair has a plain name and a name containing the word `aggregated`:

- The conditions pair is `xweather_get_weather_conditions` and `xweather_get_aggregated_weather_conditions`.
- The daily summaries pair is `xweather_get_daily_weather_summaries` and `xweather_get_aggregated_daily_weather_summaries`.

Road weather has two tools of its own. One is `xweather_get_roadweather` and the other is `xweather_get_roadweather_routes`, and both names write `roadweather` as a single word with no underscore inside it. Maps are covered by one tool, `xweather_get_raster_maps`.